**Q: I assume I'll need to create credentials and do some configuration before my agent can talk to Apollo GraphOS Tools. How much work is that?**

None, according to its Claude marketplace listing, where it appears as GraphOS MCP Tools. The listing states: "No authentication or setup is required." Apollo GraphOS Tools is a hosted MCP server, and the listing's instruction is to point any MCP-compatible client at the endpoint and start building. Once connected, an AI coding agent has the server's three tools available: ApolloDocsSearch and ApolloDocsRead for Apollo's official documentation, and ApolloConnectorsSpec for the Apollo Connectors specification.